**Six letters or one keystroke**

The same input can produce either result on a desktop controlled through the Claude API:

```json
{ "text": "Return" }
```

To write the word R-e-t-u-r-n wherever keyboard focus sits, the call is `type`, which treats the string as literal text. To tap the Return key, the call is `key`, which treats the string as the name of a key or a combination like `"ctrl+s"`. To keep that key down for a given duration, the call is `hold_key`. A handler for the computer use toolset `computer_toolset_20260801` therefore checks the block's `name` before interpreting `text`.